**At what moment does a prompt cache entry become usable by other requests?**

*I figured it's there as soon as the Claude API accepts the first request, so simultaneous calls would share it.*

That's too early. An entry in Claude's prompt cache can be read only after the first response has begun streaming. Until then it is still being written, and other requests can't use it. If you launch N requests in parallel with identical prefixes, all N pay full price, since none can read what the others are in the middle of writing. Matching prefixes and correct `cache_control` markers don't change that timing. To get reads, hold the other requests back until one response has streamed its first token.